Step 5, Valuation Reconciliation, of the initiating-coverage skill's Task 3 workflow in anthropics/financial-services builds a valuation summary table. It lists DCF (discounted cash flow) analysis, trading comps on an NTM (next twelve months) basis and precedent transactions, each with low, base and high per-share values and a weight. The weighted base values are summed into a weighted-average target, which is rounded to a price target. Upside is price target / current price - 1. In the made-up example, $23.00, $28.40 and $7.90 add up to $59.30, rounded to $59.00.